Negotiate, counter with the organization's own standard form NDA, or reject: those are the options for a non-disclosure agreement found to have significant issues. Such an agreement must not be signed as it stands, and it requires full legal review. This is the routing attached to the RED classification in triage-nda, the NDA pre-screening skill that Anthropic provides in the legal plugin of its knowledge-work-plugins repository.